Error handling that waits for a 401 from the Claude API can miss the case where no credential exists at all. A missing `x-api-key` or `Authorization` header is a cause of 401 `authentication_error` when such a request reaches the API. With Anthropic's Python SDK or TypeScript SDK, however, a credential-less call is stopped on the client side before anything is sent.